**Pine Labs One connector for Claude: which tools cover sales and money coming in?**

Among the tools listed for the Pine Labs One connector, which links Claude to a merchant's Pine Labs account, these four deal with transactions, settlements and payouts:

- `getLastTransactions` for recent transactions
- `getSettlementList` and `getSettlementByUtr` for settlements
- `getPayoutSummary` for payouts

Each name starts with `get`, in line with what the connector offers in this area: merchants view this information, and the connector does not initiate payments, refunds, payouts or transfers of funds. Results are scoped to the signed-in merchant account.